Launching a long cluster or server job and then following it from a phone is possible through the Claude mobile app. Switching computers is simple too, since no installation is involved, the cloud is the default place for code to run, and the work moves with you. Your existing Claude chats, skills, and connectors remain at hand. All of this describes Claude Science in Claude, in beta; Team and Enterprise members may need an admin to enable parts of it, and not every organization gets every feature.